A weekend project for a chess club keeps tournament pairings behind a home-network MCP (Model Context Protocol) server. Its author has a Claude Console login, `openssl` on her laptop and no wish to configure automated identity rules for a single deployment.

The manual flow for MCP tunnels on Claude Platform suits this, once she has been granted access to the research preview. No setup component runs, and she performs the provisioning herself:

1. Copy the tunnel token from the Claude Console.
2. Generate a CA and a server certificate signed by it, for example with `openssl`.
3. Register the CA in the Console.
4. Supply the token and certificate as secrets to the tunnel stack, meaning the cloudflared and proxy containers.

The guide tab to follow is "Without programmatic access". With Helm she would set `setup.enabled: false` (External mode), since the default is `true`.